**Q: I remember that Claude Code on Amazon Bedrock ignored our custom CA for token counting and credential calls unless a proxy was configured. Is that still how it works?**

That describes versions before v2.1.260. Back then, Claude Code applied your CA certificate configuration to four kinds of AWS requests (model discovery, token counting, the STS and SSO calls that resolve credentials, and the setup wizard's verification and model checks) only when they traveled through a configured proxy. On a direct connection, they trusted nothing beyond the runtime's default certificate store.

Claude Code now applies the CA configuration to those requests, so a root certificate in the OS trust store or `NODE_EXTRA_CA_CERTS` bundle is enough. One setup wizard credential lookup kept the old behavior until v2.1.261, so update to that version or later.